The Organizations page in Claude for Government is a tenant administration page, meant for the tenant administrators who create and oversee the organizations inside their agency's deployment. An organization is a workspace with its own users, seats, spend caps and product settings. From this page a tenant administrator can see every organization in the tenant, open the admin view of any one of them, add a new organization and prepare it for people, and copy the email addresses of users.